A developer storing conversations for a board-game rules helper notices a long, unreadable string attached to Claude's reasoning. She plans to cut it to fit a fixed-width database column, or to decode it to see what is inside.

That string is the `signature` field of a thinking block, and it holds the full thinking, encrypted. The Claude API uses it for two jobs: verifying that Claude wrote the block, and restoring the reasoning on later requests. It is opaque, so application code should not parse it or rely on its length.

The rules helper should save the value exactly as received, in a column with no assumed size, and send it back unchanged with its block. The signature is the same for every `display` value, so a block from `"omitted"`, with empty text, still carries the complete reasoning, just as one from `"summarized"` does.